**Worked example: a quarterly review of skills and plugins on a Claude Team plan**

Dana, an Owner, wants to learn what her organization actually uses. She opens Organization settings > Plugins & skills, where skills and plugins share one page, and starts on the "Inventory" tab. This tab covers every skill and plugin the organization governs, including those users made for themselves. Each row gives the source, version, capabilities, audience, and how many people used the item in the last 30 days.

She could search by name, but she uses the filters. Type narrows the list to skills or plugins. Audience filters by who can use an item. Source offers Your organization, Organization library (where the skills her organization manages appear), or a specific marketplace.

Filtering Source to Knowledge Work, the Anthropic-built marketplace that is added by default, she finds little use and decides that it isn't relevant to her teams. Marketplaces are managed on the "Marketplaces" tab, so she goes there, finds Knowledge Work, clicks the menu button in the upper right corner, and selects "Remove."

Back in Inventory, she opens the menu button at the end of a marketplace plugin's row. It lets her view details and files, see version history, and change default and group access.

A plugin built by a colleague catches her eye. Because a user created it, Inventory shows its metadata and sharing status but not its files. The colleague can share it with particular people or groups, or submit it for publication to the organization's library. Dana checks the "Policy" tab, which controls sharing and publishing, and will review any submission on the "Requests" tab.